A request to join orders to users on user_id, keep orders after 2024-01-01 with total > $50, group by user and return the top 10 users by order count describes a SQL query in plain language without containing the SQL. That is the intended form for the copyable prompt in a data playground: a specification of what to build rather than the raw query. Claude receives this instruction, along with that sample, from the data-explorer template in the Playground plugin for Claude Code.